A week can be lost by discovering late that an ERP vendor bills API access separately from the customer's license tier, and no surprise is more common when building a custom API wrapper. Two other things need checking up front: whether rate limits fit the data volume the skills need, and how authentication and token lifetime work. A token that expires every 90 days, for instance, requires a renewal path known to the customer. Claude for Manufacturing's custom-connector skill requires these three checks before committing to Tier 3 of its seven-tier access ladder.